An ordering agent for a chemistry lab's supplies places purchases whenever Claude requests a tool. Its Rust developer wonders what to do with a response in which one model began the work, declined, and another took over.

This arises with server-side refusal fallbacks, the Claude API beta `server-side-fallback-2026-07-01`. In the Rust SDK (the beta `anthropic` crate), such a response contains a `fallback` block, recognized with:

```rust
block.kind() == "fallback"
```

Thinking and tool calls positioned ahead of that block in `message.content` belong to the model that refused. The agent removes them first, and only then calls `tool_uses()` to find the orders to place or `add_message()` to extend the conversation. This order keeps the refusing model's tool calls from being run or sent back. The `fallback` block itself is not removed; it stays in `message.content`.